**The USD 0.50 and 2-day tolerances for deposit matching**

Less than USD 0.50 apart in amount and no more than 2 days apart in date: a QuickBooks (QB) deposit must pass both tests to match a PayPal, Square or Stripe deposit from the target month. The comparison uses the processor's net amount and its arrival date.

```
abs(QB.amount - processor.net_amount) < USD 0.50
AND abs(QB.date - processor.arrival_date) <= 2 days
```

When such a match is found, the reconciliation logic of the month-end-prep skill, in Anthropic's Small Business plugin, marks the processor deposit RECONCILED.